Planning a family trip to Portugal, Hannah collects booking pages in one document and wants both to attach web addresses to her text and to follow them without touching the trackpad. Claude Docs covers both with shortcuts. Cmd+K on a Mac, or Ctrl+K on Windows, creates a link. To open a link, she presses Option+Return on a Mac or Alt+Enter on Windows. That second shortcut also works on mentions, which are references inserted with @ that can point to another doc or to a doc tab (one of the tabs within a doc). The mention has to be selected first; then Option+Return (Alt+Enter) opens the mentioned doc tab or doc.